`argument-hint` is an optional string field, with no default, in the YAML frontmatter of a Claude Code slash command. It documents the arguments the command expects, for users and for autocomplete. The plugin-dev frontmatter reference gives its general format as a row of bracketed names, and `argument-hint: [pr-number]` as an example with a single argument.

```yaml
argument-hint: [arg1] [arg2] [optional-arg]
```